**Long chat, prompt caching on, and `usage` reports a tiny `input_tokens`. How am I supposed to measure it for compaction?**

The small number is expected. When prompt caching is active on the Claude API, `usage.input_tokens` counts only the tokens that come after the last cache breakpoint, so on its own it understates the conversation.

For deciding when to send an on-demand compaction request (a beta that has Claude summarize the conversation, using the `compact-2026-09-04` header), total four fields from the last response's `usage`:

- `input_tokens`
- `cache_read_input_tokens`
- `cache_creation_input_tokens`
- `output_tokens`

That sum estimates the size of your next request. As an alternative, send the same messages to the token counting endpoint. Either way, compare the result with a limit you set below the model's context window.